After a reorganization, the marketing department at Yuki's company is now called brand strategy. Yuki, an IT administrator, wants the groups of users in Claude Enterprise to carry the new title. Some of those groups she made by script, and others came from the company's login system.

Update RBAC Group in the Claude Platform Organization API changes an RBAC Group's name:

```
POST /v1/organizations/rbac_groups/{rbac_group_id}
```

Whether she can use it depends on where the group came from, which its source type indicates. Groups provisioned by an identity provider have source type `"scim"`, and they cannot be modified via the API. Groups created via the API have source type `"direct"`. Yuki can send the rename for the groups that she scripted, but this endpoint cannot rename the `"scim"` ones.